A customer-support platform has grown to several teams using Claude. Finance wants files, team leads want their share of the bill, and engineers wonder whether prompt caching pays off. One developer answers all of it with screenshots.

The legacy Usage and Cost API for Claude Console organizations can automate this through `/v1/organizations/usage_report/messages` and `/v1/organizations/cost_report`. Its common uses match the requests:

- **Daily usage reports** track token consumption trends.
- **Cost attribution** allocates expenses by workspace for chargebacks.
- **Cache efficiency** work measures and optimizes prompt caching.
- **Budget monitoring** sets up alerts for spending thresholds.
- **CSV export** generates reports for finance teams.

The Claude Cookbook (`https://platform.claude.com/cookbook`) has detailed implementations. If the developer is starting a new integration, the Usage and Cost Analytics API (beta) is the recommended choice, with more grouping and filtering dimensions.